Whether an organic post leads to a clear, honest next action is a question that the Social Posts Skills - Automations.app plugin in the Claude marketplace can assess. The assessment takes in the post copy, the link intent, the destination and the tracking plan. The Agent Skill responsible for it is called social-link-cta-review.